If Claude Desktop on third-party (3P) can't read `inferenceGatewayOidc`, one of its single sign-on settings for an LLM gateway, it falls back to using the gateway as the sign-in server. Two symptoms reveal this fallback. In the logs directory, `main.log` records `gateway SSO: server does not advertise device_authorization_endpoint`, and the user sees `This server isn’t set up for sign-in` on the sign-in page.